**Q: Which tool for getting text out of PDFs? Some are plain prose, some are full of tables, a few are huge.**

The choice depends on the content, according to the performance tips in the pdf skill reference of the research agent in anthropics/claude-agent-sdk-demos. For your plain prose files, it names the command `pdftotext -bbox-layout` as the fastest option for plain text extraction. For the ones full of tables, it recommends pdfplumber, which it suggests for structured data and tables. The huge files come with a warning: the reference advises avoiding `pypdf.extract_text()` for very large documents.